Adspirer Advertising Agent does more than run campaigns on ad platforms such as Google Ads and Amazon Ads. Its listing in the Claude marketplace says that the plugin can also read Google Analytics 4 and Search Console. The plugin is used from Claude and relies on Adspirer's hosted MCP (Model Context Protocol) server for running ads.